A point reported by Claude at (462, 653.5) belongs at (537.5, 760.0) on an original A4 page image of 1075x1520 pixels, when the model is on the standard resolution tier. The gap exists because the Claude API shrinks this image to 924x1307, and the reported position refers to the smaller version. Your helper `resized_size` recovers the shrunken size, and the Python function `to_relative_coordinates` performs the division.

```python
def to_relative_coordinates(x, y, original_width, original_height,
                            max_edge=1568, max_tokens=1568):
    resized_w, resized_h = resized_size(
        original_width, original_height, max_edge, max_tokens
    )
    return (x / resized_w, y / resized_h)

rel_x, rel_y = to_relative_coordinates(462, 653.5, 1075, 1520)
original_point = (rel_x * 1075, rel_y * 1520)  # (537.5, 760.0)
```